# How to clear `already_registered` when activating an Amazon S3 bucket

Customer-owned storage in Enterprise Frontier Safeguards (beta) is registered through the Admin API as External Storage and then activated. A failed check at activation returns a 400 error with `error.details.error_code` set to `storage_verification_failed`, and `error.details.failed_checks` lists objects with `check`, `role` and `message`. Ordinarily you correct each listed problem and call activate again. The `already_registered` check follows the procedure below instead.

1. **Confirm the symptom.** `failed_checks` holds one object, and its `check` is `already_registered`.
2. **Consider both explanations.** Another Anthropic organization has used part of this setup, or a different AWS account is using the bucket name. Don't rule out an organization because it was deleted, since its External Storage can still count as a use.
3. **Find out whether another organization has used this AWS account.** If one has, you can keep the account. Check that you deployed Anthropic's setup file for this particular bucket, and call activate again. If none has, skip to the next step.
4. **Start over with a new name.** When the check still fails, or no other organization has used the account, pick a new bucket name, give the bucket a key and roles of its own, and register it.
5. **Escalate a repeat.** If the new bucket fails in the same way, tell your Anthropic account team.

The attach request can raise the same check. Use these steps when it fails for `safeguards_storage`, and contact the account team when it fails for `transcripts_storage`. If your IAM roles have fixed names, such as `anthropic-efs-ingest`, the failure at attach can also mean that another organization has used the AWS account.